For a museum's research assistant, a web developer wants a tidy "pages found" panel listing the name and address of every page Claude turned up online. His first attempt, in Python against Claude on Google Cloud's Vertex AI, was a regular expression that fished links out of the answer text.

Claude's built-in web search tool returns that information in dedicated blocks, so the regular expression can go. In a response where Claude has searched, a `WebSearchToolResultBlock` contains the search results. Each `WebSearchResultBlock` is one individual search result, with a title and a URL.

The names are close but mark different levels: the block with "Tool" in its name holds the results, and the one without it is a single result. He builds each row of his panel from the title and URL of one `WebSearchResultBlock`.